**`message_start` has an empty `content`. Did Claude return nothing?**

*I read the first event of my Messages API stream, saw no content, and logged it as a failed response.*

That event is working as designed. Every Claude Messages API stream begins with `message_start`, which holds a `Message` object whose `content` is empty at that point. The output follows as a series of content blocks. After the blocks come one or more `message_delta` events, which carry top-level changes to the final `Message`, and then a final `message_stop` event closes the stream. Keep reading past the first event and treat `message_stop` as the end of the flow. Any number of `ping` events might also appear along the way.